**When Zoom webhooks do not arrive**

If Zoom webhooks, which deliver real-time events to an integration, are not arriving, the requirement to check is CRC validation. That diagnosis comes from the Zoom plugin's `build-zoom-rest-api-app` skill in anthropics/knowledge-work-plugins, which states that this validation is required. For the implementation, the skill directs developers to its Webhook Server example, stored at `examples/webhook-server.md` within the skill's directory.